Suppose a GitHub Actions workflow in an infrastructure repository needs to manage a Claude organization's Workload Identity Federation setup. It requires a federation rule with the OAuth scope `org:admin`, a setting found under **Advanced rule options**. The rule's target is an admin service account, either an existing one that you pick or a new one that the wizard creates with the Admin organization role. To begin, open `platform.claude.com/keys/workload-identity` in the Claude Console and select **Connect workload**.